**Operations available on Claude Platform telemetry destinations**

*Telemetry destinations for Claude API tracing: create and delete only, right? So fixing one means tearing it down and starting over?*

No, the set is wider than that. Claude Platform has five kinds of request for telemetry destinations and their workspaces: create, list, update, delete and test. To change an existing destination, send an update request instead of rebuilding it. A test request is there when you want to try a destination out, and a list request shows what has been set up. Among the fields in the responses are `state` and `delivery_health`. The reference for these requests is in the beta organization part of the API docs.